**I organized our repo skills into categories, like `.claude/skills/tools/code-review/SKILL.md`, and my Managed Agents session doesn't discover them. What layout does it want?**

Your skill is nested one level too deep. Claude Managed Agents scans a repository mounted through the `github_repository` resource for skills at `.claude/skills/<skill-name>/`, exactly one directory down, at the repository root. Moving the file to `.claude/skills/code-review/SKILL.md` fixes the layout.

These placements are not discoverable:

- A bare `.claude/skills/SKILL.md` has no skill directory around it.
- A path such as `.claude/skills/tools/code-review/SKILL.md` is nested too deeply.
- A `skills/` directory outside `.claude` is in the wrong location.

The scan happens once, at session start, so begin a new session after you restructure the folders.